**Linux sandbox instructions and server reachability (Claude Code 2.1.326)**

The sandbox instructions that Claude Code gives Claude on Linux were improved in version 2.1.326, dated November 16, 2026. They gained an explanation that a server launched in the sandbox can be reached only from the command that started it. The update concerned what Claude was told about sandbox behavior, and it applied to Linux.